**What a 200 from Delete Code Artifact means**

Delete Code Artifact (`DELETE /v1/compliance/apps/code/artifacts/{artifact_id}`) in the Claude Compliance API answers with status 200 once the deletion is initiated and the Artifact is claimed. That status does not say that the content is already gone, because content removal completes asynchronously. The deletion it starts is permanent, covers all versions of the Code Artifact, and cannot be undone.